**Code review check: how is on-demand compaction switched on?**

*Reviewing a PR that nests the compaction setting inside a message and also uses message threads. Looks off to me. What should it be?*

Two things need fixing. Compaction on demand, the beta Claude API feature where you request a server-written summary of older turns, is enabled with the beta header value `compact-2026-09-04` and the `compaction` parameter. That parameter is top-level on the request, so it does not belong inside a message. The second problem is larger: compaction on demand is not available with message threads. If the application has to stay on threads, look at the other kind, compaction at a token threshold. It is also in beta and has its own beta header.